Waiting for Anthropic to confirm a stolen credential is not a workable plan when you self-host sandboxes for Claude Managed Agents, a beta feature. Anthropic may see that usage looks unusual, yet it has no way to know that a compromise took place. The decision to act rests on your own suspicion, and the action is immediate revocation followed by a new key. This limit applies to `ANTHROPIC_ENVIRONMENT_KEY`, the environment service key scoped to one environment's work queue.